Hannah designs the interface of a writing app that connects to outside servers. Users want to see what a server asks their model and to read the reply before it leaves the app, but her current design has a single confirmation dialog.

The app is a Model Context Protocol (MCP) client supporting sampling, the feature that lets servers request model generations through the client. Its message flow has two human review points. First, the client presents the sampling request to the user, who approves or modifies it before it is forwarded to the LLM. Second, the client presents the LLM's generation, which the user approves or modifies before it returns to the server. Hannah adds the second step; the protocol mandates no particular interface pattern.

Sampling is deprecated as of protocol version 2026-07-28. Existing implementations SHOULD migrate to direct LLM provider API integration, and new ones SHOULD NOT adopt it.